Before letting an agent touch a client's ad campaigns through an outside server, a marketing agency's developer sketches a proxy that would hold each action until an account manager clicks "approve."

Claude Managed Agents (beta) already starts from that behavior. With the MCP connector, the tools of a Model Context Protocol (MCP) server are exposed through an `mcp_toolset` entry, and its default permission policy is `always_ask`: a user must approve every tool call before it runs. A plain entry is enough to get this:

```json
{ "type": "mcp_toolset", "mcp_server_name": "ads" }
```

The developer's app still has to handle the confirmation requests. If some tools later prove safe to run freely, `permission_policy` configures the behavior, and it is accepted on individual `configs` entries. One caution applies: on Amazon Bedrock the default policy is different, so `always_ask` cannot be assumed there.